Writing an internal briefing, a security analyst needs a baseline number: how often can an attacker hijack an AI browsing agent that lacks its new protections, and under what test conditions?

Anthropic published such a figure for the pilot version of Claude in Chrome on August 25, 2025. It ran adversarial testing for prompt injection, the attack in which instructions are hidden in websites, emails or documents to trick an AI into harmful actions. The testing evaluated 123 test cases representing 29 different attack scenarios. Browser use without Anthropic's safety mitigations showed a 23.6% attack success rate when deliberately targeted by malicious actors.

Two conditions belong beside the number in her briefing. The rate describes deliberate targeting without the mitigations, and all of the red-teaming and safety evaluations were conducted in the extension's experimental "autonomous mode."